# The proxy configuration, annotated key by key

In the quickstart for MCP tunnels on Claude Platform (research preview), the proxy is the container that terminates inner TLS and holds the routes to your MCP servers. One short YAML file, `config/mcp-proxy.yaml`, controls it. This is the template as written from a bash heredoc:

```yaml
listen_addr: ":8080"
tunnel_domain: ${TUNNEL_DOMAIN}
tls:
  cert_file: /data/tls.crt
  key_file: /data/tls.key
routes:
  echo: http://hello-mcp:9000
```

`listen_addr` puts the proxy on port 8080. The companion `cloudflared` container targets that port with `tunnel --no-autoupdate run --url http://localhost:8080`, and `network_mode: "service:mcp-proxy"` attaches it to the proxy's network.

`tunnel_domain` takes the domain shown for the tunnel in the Claude Console. On Windows the line reads `tunnel_domain: $env:TUNNEL_DOMAIN` inside a double-quoted here-string (`@"..."@`). The Compose file uses a single-quoted here-string (`@'...'@`) instead, and both are piped to `Set-Content -NoNewline -Encoding ascii`.

`tls` names the server certificate and key as the container sees them. The volume `./data:/data:ro` supplies them, read-only, from the host's `./data` directory.

`routes` maps a name to a server address. The name doubles as the **Subdomain** you enter in the Console. With `echo` as the subdomain and `mcp` as the **Path**, the sample server's address is `https://echo.<your-tunnel-domain>/mcp`.

The file itself reaches the container through `./config/mcp-proxy.yaml:/etc/mcp-gateway/config.yaml:ro`, so the path inside differs from the path on disk. The container runs `us-docker.pkg.dev/anthropic-public-registry/images/mcp-proxy`, referenced by a sha256 digest.